**Bun and other package managers in Claude Code cloud sessions**

An install with Bun may misbehave in a Claude Code cloud session that runs in an Anthropic-hosted environment, and Bun isn't the only package manager affected. Everything the session's VM sends outward is routed through an intermediary that some package managers don't handle correctly. That intermediary is the security proxy, and compatibility with it is a known limitation of using SessionStart hooks to install dependencies in cloud sessions.